To end storage of what was recorded about a security control in claude.ai, a person clears the record. Otherwise its fields and its written comment stay until Anthropic deletes them together with the organization. Clearing or replacing is not certain to remove the comment, because an error during either operation might leave it in storage. These are the retention rules for an attestation made on the Security posture page.